**`skippedLinks` in `rewindFiles` responses**

`skippedLinks` is an optional count that version 0.3.216 of the Claude Agent SDK for TypeScript added to `rewindFiles` responses. It gives the number of paths that the rewind safety guards refused to restore or delete. Because the field is optional, code that reads a `rewindFiles` response should allow for `skippedLinks` being absent.